A QA engineer needs a realistic fixture to test code that reports which GitHub repositories a Claude Tag Bundle grants Claude, and an invented payload might not match the real shape. The Claude API's beta Get Bundle Repositories endpoint, `GET /v1/organizations/claude_tag/bundles/{bundle_id}/repositories`, has this example 200 response:

```json
{
  "bundle_id": "capp_011CZkZjLP1cWxj5EtMmdgbq",
  "read_only_repositories": [
    "acme/docs"
  ],
  "repositories": [
    "acme/api",
    "acme-labs/*"
  ],
  "type": "bundle_repositories"
}
```

It makes a useful fixture because it exercises several cases at once. `acme/docs` is granted read-only. `acme/api` is a single repository with write access. `acme-labs/*` grants write access to every repository Claude's GitHub App reaches in the `acme-labs` GitHub organization. The `type` field carries its fixed value, `"bundle_repositories"`.